A script that needs to know whether it runs in a subprocess spawned by Claude Code can look for `CLAUDECODE`, which equals `1` there:

```bash
echo $CLAUDECODE
```

The value appears in hook and status line commands, tmux sessions, the Bash and PowerShell tools, and stdio MCP server subprocesses. It also appears in the integrated terminals of IDE extensions. A narrower question needs another variable: `CLAUDE_CODE_CHILD_SESSION` shows whether the process came straight from a tool call or hook, as opposed to living inside a stdio MCP server that Claude Code started.